**Q: My `claude -p` script started failing with "Auto mode needs a newer version of Claude Code". We route traffic through a company gateway. How do I get it running again?**

Start by updating Claude Code with the steps that match how you installed it, then rerun your `claude -p` command. For an interactive session, restart Claude Code after the update.

Your gateway is the other suspect. This 400 error also appears when a request arrives without auto mode's server-side check, and on Claude Code v2.1.345 or later a gateway may be removing that check from the request. If you're on one of those versions and get the error, debug the auto mode checks through the gateway.